**The Create Listing for Etsy Plugin: An Overview**

Create Listing for Etsy is a plugin offered in the Claude marketplace for people who sell on Etsy. A seller supplies a photo and a few facts about a product, and the plugin writes the parts of an Etsy listing: a title, 13 tags, a description and a category. The result is saved as a draft, so the seller can check it.

New listings are the core task, and the plugin covers three further kinds of work. It can add sizes, colours and personalization to a listing. It can copy one of the seller's own listings. It can also write text for a Printify product.

The plugin ships with two kinds of component. The first is a connector named Makebox, which connects to mcp.makebox.ai. The second is a set of seven skills, each a named unit that handles one task and comes with a description of when to use it:

1. add-options-and-sizes
2. add-personalization
3. copy-a-listing
4. digital-listing
5. listing-from-photo
6. missing-facts-check
7. printify-listing

The skill names line up with the tasks above. Sizes and colours belong to add-options-and-sizes, personalization belongs to add-personalization, copying belongs to copy-a-listing, and Printify text belongs to printify-listing. Building a listing from a picture is the job of listing-from-photo. The remaining two skills are digital-listing, for downloads, and missing-facts-check, for finding what a listing still lacks.